A placeholder message fills the user turn of a Claude API pre-warm request, the `max_tokens: 0` call that writes the prompt cache in advance. It can be as short as this:

```json
{"role": "user", "content": "warmup"}
```

Any string will do as long as it is not whitespace alone. The API reads the text during prefill, when it processes the input, and never responds to it. One rule applies: the `cache_control` marker, which sets the cache breakpoint, must not be placed on this message. It belongs on the system prompt or tool definitions.